**Overriding page inspection in the browser toolset**

Looking at a page, its console or its network activity falls to a group of members in the Claude API browser tool family, and each one can be overridden separately. Page content is covered by `read_page`, `get_page_text` and `find`, console and network by `read_console` and `read_network`, and visual inspection by `screenshot` and `zoom`. To change any of them in the beta Messages endpoint (POST `/v1/messages`), a developer adds its name as a key under `configs` on `browser_toolset_20260801`. Unlisted members stay at their defaults.